**Telling which tool calls are waiting on you (Claude Managed Agents)**

During one session, a hosted agent in Claude Managed Agents may produce many tool-use events, and the client has to pick out those that cannot proceed without its answer. Each event carries that information in a field. A call that is paused until a `user.tool_confirmation` arrives has the value `ask` there, and every event so marked must be answered. The field is named `evaluated_permission`.